**Explainer: what a Claude API span can contain, and who keeps it**

A Claude API destination, the OTLP endpoint that receives OpenTelemetry spans for your organization, can be set to **Full content**. People who choose that setting expect prompts and responses in their spans. The setting alone doesn't guarantee them. When they're missing from a **Full content** destination, one thing to check is whether the organization has a HIPAA or FERPA data-handling restriction with Anthropic.

For HIPAA, the status of API tracing is "Not eligible". Export isn't closed to those organizations entirely: HIPAA organizations can export metadata.

Zero data retention (ZDR) is assessed separately and per feature. Each span carries the same ZDR eligibility as the feature that produced it:

- **Messages API.** API tracing is ZDR eligible, and `/v1/messages` is the applicable endpoint. Restrictions apply to Covered Models.
- **Claude Managed Agents.** This feature isn't eligible for ZDR, so the spans that it produces aren't either.

Custody changes at delivery. From that point the data is held outside Anthropic by the service that you chose, and that service's retention and access controls govern it. If delivered spans include prompts and responses, who can read them and how long they last are questions for that service's settings.

SDK spans, which come from tracing in your own client, follow a different path. They travel directly from your environment to your exporter.